`response.raise_for_status()` guards the pushed authorization request in Python code for Sign in with Claude (beta). Here `response` is the `httpx` result of the POST to `https://auth.claude.com/v1/oauth/par`. Calling the method before reading the body halts the code on an error response, which matters because the browser must not be redirected when the request fails.

```python
response.raise_for_status()  # on an error, do not redirect the browser
request_uri = response.json()["request_uri"]
```